**Opting in to the Resumable Messages beta**

Resumable Messages, which continues a paused Claude API turn in a later request, is in beta and needs two things on a request: the header `anthropic-beta: resumption-2026-10-08` and a `resumption` parameter whose type is `enabled`.

```json
"resumption": {"type": "enabled"}
```

Its beta status has contractual meaning too. Anthropic provides it under the customer's agreement, for example the Commercial Terms of Service, together with the Beta Services section of the Service Specific Terms.